**Define key administrative permissions** is a step of the AWS KMS Create key wizard that lists IAM roles able to administer the new key. When the key is for customer-managed encryption keys (CMEK) on Claude Platform on AWS, select none of them and click **Next**. Nothing is missing as a result, since the key policy you prepared already hands full administrative control of the key to your AWS account.